**Several sessions share one memory store, and one of them made a mess last night. How do I see just what that session changed?**

Call ListMemoryVersions with the `session_id` filter. In Claude Managed Agents, memory versions are the immutable snapshots recorded for each mutation of a memory, and this endpoint returns them newest-first:

```http
GET /v1/memory_stores/{memory_store_id}/memory_versions?session_id={session_id}
anthropic-version: 2026-10-21
anthropic-beta: agent-memory-2026-07-22
x-api-key: <key>
```

For a time window such as last night, the filters are `created_at_gte` and `created_at_lte`. Three others exist: `memory_id` for one document, `operation` for `created`, `modified` or `deleted`, and `api_key_id` for an API key. The endpoint is in beta, and sending `managed-agents-2026-04-01` alongside the memory header returns a 400.